A finance dashboard showing the spend limit in effect for every Claude Enterprise member, next to their increase requests, only reads from the Spend Limits API. The scope for its Enterprise Admin API key is `read:spend_limits`. If the dashboard later gains buttons to approve or deny a request, or to set or clear one user's limit, the key also needs `write:spend_limits`.